Sam heads customer support and has hired three new people. He wants each of them to have an assistant that already carries the team's know-how and reaches the team's software, without setting up every piece by hand.

Plugins for Claude Cowork, Anthropic's product for delegating work to Claude, serve this purpose. A plugin bundles tools, knowledge and workflows into a single install, so that Claude, in Anthropic's words, "shows up as a specialist from day one." Three kinds of component are involved. Skills hold domain knowledge and best practices. Tools connect Claude to the software the team already uses. Sub-agents are specialized agents that handle specific tasks end-to-end. For Sam's new hires, one install brings the bundle in together.